**`ResourceTemplateReference` (MCP schema 2026-07-28)**

`ResourceTemplateReference` is a reference to a resource or a resource template definition in the Model Context Protocol (MCP). It is one of the two types accepted as the `ref` of a `completion/complete` request, alongside `PromptReference`. Both of its fields are required: `type`, fixed at `"ref/resource"`, and `uri`, which holds the URI or URI template of the resource.

```ts
interface ResourceTemplateReference {
  type: "ref/resource";
  uri: string;
}
```